Deleting the user profile of an Enterprise Frontier Safeguards (EFS) customer with a linked workspace on Claude Platform takes five steps in order. The platform stops requests and gets open Safety Cases closed. It saves or deletes files and results. It archives each linked workspace. It waits 3 hours if a bucket was attached. Finally, it sends the delete request.